**Q: I keep seeing "csharp-lsp" mentioned next to Claude Code. What is it?**

csharp-lsp is the identifier of C# LSP, a plugin listed in the Claude plugin marketplace on claude.com. Its listing describes it as a "C# language server for code intelligence." A language server is a program that analyzes source code and supplies information about it to other tools. The C# LSP plugin integrates such a server into Claude Code, so that Claude Code has code intelligence when working in C# projects. In practice that covers things like completions, diagnostics and symbol navigation in .cs files.